# Troubleshooting: a Managed Agents event stream request on Claude Platform on AWS

**Situation.** A curl command written for the Claude API was adapted for Claude Platform on AWS, and it doesn't return the session's events. The endpoint in question is the beta Stream Events endpoint of Claude Managed Agents, which delivers a session's events as server-sent events.

**Reference request.** Compare the command against this example, line by line:

```bash
curl https://aws-external-anthropic.$AWS_REGION.api.aws/v1/sessions/$SESSION_ID/events/stream \
    -H 'anthropic-version: 2026-10-21' \
    -H 'anthropic-beta: managed-agents-2026-04-01' \
    --aws-sigv4 "aws:amz:$AWS_REGION:aws-external-anthropic" \
    --user "$AWS_ACCESS_KEY_ID:$AWS_SECRET_ACCESS_KEY" \
    -H "x-amz-security-token: $AWS_SESSION_TOKEN" \
    -H "anthropic-workspace-id: $ANTHROPIC_AWS_WORKSPACE_ID"
```

**Checks.**

1. Look at the hostname first. It should be `aws-external-anthropic.$AWS_REGION.api.aws`, with the AWS region inside it, and not `api.anthropic.com`.
2. See whether a bearer API key was carried over from the Claude API command. The AWS example signs the request with AWS SigV4 instead, which curl does through `--aws-sigv4 "aws:amz:$AWS_REGION:aws-external-anthropic"`.
3. Confirm that `--user` holds the access key id and the secret access key, joined by a colon.
4. Make sure the session token is sent in the `x-amz-security-token` header. That value is `$AWS_SESSION_TOKEN`, an AWS credential, and is separate from `$SESSION_ID`, the Managed Agents session named in the path.
5. Verify the workspace. The AWS example identifies it with the header `anthropic-workspace-id: $ANTHROPIC_AWS_WORKSPACE_ID`.

`AWS_REGION` appears twice in the command, once in the hostname and once in the signing string, so an unset variable leaves both incomplete.